A bioinformatics lab runs sequence alignments through an MCP server that goes silent for up to ten minutes while it computes. The lab's shared setup makes Claude Code abort tool calls that stay idle too long, and Hana's alignments keep getting cut off. She does not want to loosen the rule for the other servers.

The idle abort comes from `CLAUDE_CODE_MCP_TOOL_IDLE_TIMEOUT`. In Claude Code v2.1.203 or later, a per-server `timeout` of at least 1000 in `.mcp.json` also sets the minimum idle window for that server's tool calls, so the idle timeout never aborts them sooner.

Hana sets `timeout` to 900000 milliseconds, or 15 minutes, on the alignment server. The same field overrides `MCP_TOOL_TIMEOUT`, the tool-execution timeout, for that server, so the value must cover a whole run. Per-server values below 1000 are ignored, and versions before v2.1.203 lack the idle floor.